**Content scanning and the stored result**

Content scanning of plugin versions can be on or off, and no field in Claude Platform's Plugins API shows which. Unless you know that it is off, handle a blocking scan result as though scanning is on. While scanning is off, a scan normally blocks nothing, and you can go on with the version. The result is still stored, however. If someone turns content scanning on later, that stored result counts from then on.